Every time Leila edits the instructions behind her store's product-description generator, she reads a handful of results and guesses whether things improved. Last week's change fixed shoes and broke jewelry. The Claude Academy course "Claude on Google Cloud" addresses this kind of guesswork. It teaches designing and evaluating prompts with systematic testing workflows and automated grading techniques, so results are measured instead of skimmed. It also teaches prompt engineering principles, including XML tag structuring, example-based learning and output control. Two of the course's sections are named for these topics, "Prompt evaluation" and "Prompt engineering techniques". Leila needs Python proficiency and basic JSON knowledge to take the course.